Deciding what a research project should hold fixed and what it should let float gets roughly 2-3 days in the problem selection workflow of Anthropic's Bio-Research plugin. The work starts with a list of every project parameter, sorted into fixed and floating, followed by a check for too much or too little constraint. A strategic parameter is then chosen to be fixed, and flexibility is planned for contingencies. All of it ends in a 2-page Parameter Strategy Document. The scientific-problem-selection skill calls this step Parameter Strategy: Skill 4, and Phase 5 of its Skill 9 Meta-Framework.